**How can my token callback tell who a self-hosted Claude Managed Agents session belongs to? I sometimes see an issuer of "cma", which isn't our identity provider.**

Read the `principal` object. When the server uses the `oauth_exchange` supplier for short-lived model gateway tokens, its `POST` to your assertion callback includes `principal`, which identifies the caller that created the session.

For a caller authenticated through single sign-on, `issuer` holds that caller's `issuer_url` and `subject` holds the caller's subject. When the session was created with the server API key, you get this value:

```json
{"issuer": "cma", "subject": "server"}
```

An issuer of `cma` with the subject `server` therefore tells you that the server API key created the session, as opposed to a single sign-on caller.